Claude Haiku 4.5, Claude Sonnet 4.6, Claude Opus 4.5 and Claude Opus 4.6 form the complete set of models whose prompts can be measured in advance on one particular AWS platform. That platform is Amazon Bedrock (bedrock-runtime), and the feature is token counting, which gives an input token estimate before a request. A developer who uses bedrock-runtime with any other Claude model will not find token counting available for it there.